Organisation information, an organisation's financial year and connected organisations each have a tool named for them in the Xero plugin on the Claude marketplace. In that order, the tools are `get_organisation_info`, `get_organisation_financial_year` and `get_connected_organisations`. Anyone writing out these identifiers should note that the spelling is British, so the word contains an s where American English has a z.